Three tool names on a Claude marketplace listing refer to motion assets: `list_motion_assets`, `get_motion_asset` and `materialize_motion_asset`. The verbs in those names are list, get and materialize. The connector that provides all three is AI Producer by OpusClip, described in its listing as a way to create an editable talking-head video in chat.